How much harm a compromised AI agent does depends on speed, in Anthropic's view. Shortening the time that the compromised agent keeps operating, and limiting the blast radius (the reach of the damage), calls for a quick return to a known-good state. Anthropic's guide "Zero Trust for AI agents" groups the controls that provide this fast restoration under the name recovery capabilities.